Proving control of a Team Chat bot's Bot Endpoint URL takes a token exchange with Zoom. Zoom sends a `plainToken` in the payload, and the required answer echoes it alongside its HMAC-SHA256 digest, computed with the secret token:

```javascript
{
  "plainToken": "xyz123abc",
  "encryptedToken": "hmac_sha256(plainToken, secret_token)"
}
```

In the Zoom plugin for Claude, the sample code reads the secret from `ZOOM_VERIFICATION_TOKEN`, encodes the digest as hex and responds with HTTP 200. The event that starts this exchange is `endpoint.url_validation`.